**Q: I'm nervous about running the delete step in the Zoom plugin's recording pipeline. Anything removed through the API is gone for good, isn't it?**

Not necessarily, because it depends on the `action` parameter of the request. The Recording Download Pipeline guide in the partner-built Zoom plugin (anthropics/knowledge-work-plugins) describes two values for deleting a meeting's cloud recordings. With `action: 'trash'`, the recordings move to trash, and the guide says they are recoverable for 30 days. With `action: 'delete'`, they are deleted permanently. The guide's example uses `trash` and leaves the permanent option commented out:

```javascript
params: { action: 'trash' },  // Move to trash (recoverable for 30 days)
// params: { action: 'delete' }, // Permanent delete
```

These lines belong to the DELETE request sent to the meeting's recordings endpoint on `api.zoom.us`.